Launching, making, using, selling or importing a product is a business decision that should be informed by a formal freedom-to-operate study and counsel's judgment, not by a triage, and a registered patent attorney or agent has to evaluate before the triage is relied on for a product decision. That message heads every output of the fto-triage skill in Anthropic's claude-for-legal ip-legal plugin, in a disclaimer beginning "This is not a freedom-to-operate opinion." The skill describes it as "The loudest guardrail in the plugin" and forbids softening it.